# How to Launch a Plugin Agent and Check Plugin Resources from a Command

These steps follow the command-development skill in the plugin-dev plugin (anthropics/claude-plugins-official). They apply to Claude Code plugin slash commands, which are Markdown prompts bundled with a plugin.

**1. Confirm that the agent exists.** It must be in the `plugin/agents/` directory. The skill states that Claude launches it with the Task tool.

**2. Name the agent in the prompt.** Agents suit complex tasks, such as the deep code review below, where `@$1` references the file given as the first argument.

**3. Document the agent's capabilities and reference its resources.** The example lists what the agent analyzes and two files under `${CLAUDE_PLUGIN_ROOT}`, the variable holding the plugin's absolute path.

```markdown
Initiate comprehensive review of @$1 using the code-reviewer agent.

The agent will analyze:

- Code structure
- Security issues
- Performance
- Best practices

Agent uses plugin resources:

- ${CLAUDE_PLUGIN_ROOT}/config/rules.json
- ${CLAUDE_PLUGIN_ROOT}/checklists/review.md
```

**4. Validate plugin resources before processing.** A separate example, an analyzer command, shows the pattern. It permits `Bash(test:*)`, applies `test -x` to the script and `test -f` to the config, and echoes ✓ or ✗ for each.

```markdown
---
description: Run plugin analyzer
allowed-tools: Bash(test:*)
---

Validate plugin setup:

- Script: !`test -x ${CLAUDE_PLUGIN_ROOT}/bin/analyze && echo "✓" || echo "✗"`
- Config: !`test -f ${CLAUDE_PLUGIN_ROOT}/config.json && echo "✓" || echo "✗"`

If all checks pass, run analysis.
Otherwise, report missing components.
```

The analysis goes ahead only when every check passes; otherwise the command reports what is missing.

**5. Review the validation against the skill's best practices.** Checks belong early in the command, error messages should be helpful, corrective actions should be suggested, and edge cases should be handled gracefully.